A team building on Claude can control what end customers see, control which instructions reach the model, and make sure both controls keep holding over time. Answering only from sources you control serves the first aim. Protecting against instructions hidden in files or web pages serves the second, and trying to break the limit before launch serves the third. These aims match the three groups of guardrails that make an offering non-promptable: those limiting output, those limiting instructions, and those keeping limits working.